# How to page through a Plugin's versions with curl

These steps use List Plugin Versions, part of Anthropic's Plugins API. The API serves Claude Enterprise organizations only, and excludes Claude Platform (Claude Console) organizations and those with HIPAA readiness enabled.

**1. Send the first request.** Put the Plugin's ID in `PLUGIN_ID` and your key in `ANTHROPIC_API_KEY`:

```bash
curl https://api.anthropic.com/v1/organizations/plugins/$PLUGIN_ID/versions \
    -H 'anthropic-version: 2026-10-21' \
    -H "Authorization: Bearer $ANTHROPIC_API_KEY"
```

You may send `anthropic-beta: ce-plugins-2026-09-01`, but the endpoint works without it. Leaving it out, as this command does, makes the `anthropic-version` header mandatory.

**2. Choose a page size.** With no `limit` query parameter, a page holds 20 items. Any value from 1 through 1000 is valid.

**3. Read the two top-level fields.** `data` is an array of `BetaPluginVersion` objects. `next_page` is either a string token or null.

**4. Ask for the next page.** When `next_page` holds a token, send it back in the optional `page` query parameter, which accepts up to 2048 characters:

```bash
curl "https://api.anthropic.com/v1/organizations/plugins/$PLUGIN_ID/versions?limit=100&page=page_MjAyNi0wOS0xNlQxNDowNTowOVo" \
    -H 'anthropic-version: 2026-10-21' \
    -H "Authorization: Bearer $ANTHROPIC_API_KEY"
```

Note the difference in names: the response field is `next_page`, while the request parameter is `page`. Repeat the step with the token from each new response. A null `next_page` leaves no token to pass, so the loop stops there.